**Q: I've written very detailed instructions for Claude. Why would examples do any better than a careful description of what I want?**

Examples show rather than tell. Instead of trying to put exactly what you want into words, you demonstrate the desired output directly with a sample input and its ideal response. This makes prompts much more reliable, and it helps Claude understand subtle requirements that can be hard to express in instructions alone. Sarcasm in tweet classification is a good illustration: pairing "Oh yeah, I really needed a flight delay tonight! Excellent!" with the label "Negative" demonstrates the handling you want in a single concrete case.